**Exporting the admin token is half of the setup**

Exporting an `org:admin` access token does not guarantee that the token reaches Claude Platform. On a machine already used for everyday Claude API work, an API key may still be in the environment, and both the Python client `anthropic.Anthropic()` and the `ant` CLI send that key in preference to the token. Creating, validating, and attaching a customer-managed encryption key (CMEK) through the Admin API requires the token. The variable to keep is `ANTHROPIC_AUTH_TOKEN`, and the variable to unset is `ANTHROPIC_API_KEY`.

```bash
unset ANTHROPIC_API_KEY
```